A travel-booking company keeps revising its itinerary-planning agent. The developer behind the customer-facing Go service wants sessions to use the exact revision the team tested, and his stopgap was to clone the agent under a new name after every round of testing.

Claude Managed Agents, found under `client.Beta` in the Go SDK, lets a session name a specific agent version. The `Agent` field is a union: `OfString` takes just an agent ID, while the typed `OfBetaManagedAgentsAgent` variant takes both an ID and a version.

```go
session, err := client.Beta.Sessions.New(ctx, anthropic.BetaSessionNewParams{
    Agent: anthropic.BetaSessionNewParamsAgentUnion{
        OfBetaManagedAgentsAgent: &anthropic.BetaManagedAgentsAgentParams{
            ID:      agent.ID,
            Version: anthropic.Int(agent.Version),
        },
    },
    EnvironmentID: environment.ID,
})
if err != nil {
    panic(err)
}
```

This pins the session to the version held in `agent.Version`, wrapped with `anthropic.Int`. The field name depends on the SDK release: Go SDK 2.16.0 and earlier call it `OfBetaManagedAgentsAgents`.